**Features in days instead of weeks**

Production-ready features launch "in days instead of weeks" at one frontline workforce management company whose team develops with AI tools like Claude Code, its Chief Product Officer said in an Anthropic case study. He credited Claude as well with making real-time candidate screening, automated document generation and sentiment analysis possible at a new scale. These are the claims of Salim Jernite of Fountain.